**Deciding whether the freee plugin suits a task**

The freee plugin in the claude.com marketplace is meant for people who want Claude to work with freee products. A few questions show whether it matches the job at hand.

*Does the work live in a freee product?* The plugin is freee's official plugin for freee Accounting, HR, Invoice and other freee products, and it reaches them through the freee Remote MCP server. Work kept in those products is the kind of work the plugin is meant for.

*Is the task among those the skill names?* The plugin includes one listed skill, freee-api-skill, whose description names these freee tasks:

- expense reimbursement (経費精算)
- transaction registration (取引登録)
- attendance time-clocking (勤怠打刻)
- pay slips (給与明細)
- quotations (見積書)
- trial balances (試算表)
- journal entries (仕訳)
- employee management (従業員管理)
- man-hour registration (工数登録)
- sales management (売上管理)

On the marketplace page the description is cut off partway through the next item, so these ten are not the full list. A task missing from them may still be covered.

*Which components are involved?* The freee-api-skill works in conjunction with freee-mcp and freee-sign-mcp, so those are the two names to recognize when using the skill.

When the answers line up, the marketplace page for the freee plugin offers an "Add to Claude" link, which opens in a new tab.